# How to Finish Task 4 After the Mandatory Charts

This guide covers the later steps of Task 4 (Chart Generation) in the initiating-coverage skill, which ships in the equity-research plugin of Anthropic's financial-services GitHub repository. Task 4 must not start until Tasks 1, 2 and 3 (company research, financial model and valuation) are complete. Step 3 builds the four mandatory charts: chart_03, chart_04, chart_28 and chart_32. The work then continues in this order.

**Step 4: complete the required set.** Claude creates every chart still outstanding on the required list, which brings the count to 25. Each of them has a specific purpose in Task 5. The list is organized into six groups: Investment Summary, Financial Performance, Company 101, Competitive & Market, Scenario Analysis and Valuation. Investment Summary contains a single figure, chart_01, Stock Price Performance. It is a line chart that plots the stock price against a market index over 12-24 months, and it appears on page 1 of the final report.

**Step 4B: add optional charts if wanted.** This step can be skipped. Taking it means adding between 1 and 10 charts from the optional list, which lifts the total from 25 to somewhere in the range of 26-35. The extra charts provide more visual storytelling and help the report meet the density target in Task 5, stated as "1 chart per 200-300 words".

**Step 5: write the chart index.** Claude creates a text file that documents all of the charts. In the skill's sample code, an index entry pairs a filename with a description, as in this line for the page 1 chart:

```python
"chart_01_stock_price_performance.png - Stock Price Performance (12-24M)",
```